`client.beta.sessions.events.send` is the method of the Claude Managed Agents TypeScript SDK (beta namespace) that delivers client events to a session. The first argument is the session ID, and the second is an object with an `events` array. Tool confirmations and custom tool results both travel through this one method, and each event's `type` says which it is. Here it carries a confirmation:

```typescript
await client.beta.sessions.events.send(session.id, {
  events: [
    { type: "user.tool_confirmation", tool_use_id: event.id, result: "allow" },
  ],
});
```

A `user.custom_tool_result` event goes into the `events` array the same way.